**A survey that looks active after the session was shelved**

An amateur astronomy club's site archives last month's observing session. The request succeeds, yet the page still shows a star-catalog comparison spinning, because the site waits for an ending event on its live connection.

That comparison was an open workflow run in Claude Managed Agents (beta), an agent-written program executing on the server. An archive that succeeds ends every open run with `{"type": "stopped"}`. The run's `workflow_run.status_ended`, and the `workflow_run.phase_ended` of any phase still open, don't arrive on the stream afterward. The site reads them by listing the session's events.

Deletion offers less. After a delete succeeds, no `workflow_run` event reports the end of the session's runs, so the site clears its own records when the delete returns. Either request might instead return 400 while a run is open.